**I'm going through the self-hosted sandboxes examples for Claude Managed Agents in claude-quickstarts. I assume every webhook-based provider comes with its own agent definition and its own environment?**

No, they share one. In the anthropics/claude-quickstarts self-hosted sandboxes examples, the five webhook-started providers use a single agent-and-environment pair, and that pair is kept in the `webhook-demo/` directory.

The agent and the environment are both files, and they are created with `ant apply`. A self-hosted environment here is a work queue from which your own compute claims sessions. Defining the agent and the environment as files is one of the six changes made when these examples moved to claude-quickstarts from anthropics/claude-cookbooks.